Inside the environment where an aquarium's water-quality agent works, a small script watches sensor files. When pH drifts, the script tries to post a heads-up into the conversation, using the credential it found there. The API answers with a 403.

Claude Managed Agents (beta, header `managed-agents-2026-04-01`) doesn't accept a `user.message` event for a session with async tools when the request uses a credential that Anthropic issued to the agent's environment. A credential limited to one session is refused in the same way. The status can be 403 or 400, so error handling should expect both.

The fix is to change who sends the message. The aquarium's own application should take over the pH alert and send the `user.message` event itself, instead of leaving it to the script in the environment.